**Background sessions and worktrees in Claude Code 2.1.143**

Gitignored or in-progress files could be lost when Claude Code's worktree cleanup resorted to `rm -rf` after a failed `git worktree remove`. Version 2.1.143 removed that fallback. Some repos are a poor fit for worktrees in the first place, and for those the release offers a way for background sessions to skip `EnterWorktree` and make their edits straight in the working copy. The setting that does this is:

```
worktree.bgIsolation: "none"
```